Re-verifying prompt-cache health is a recurring task in a Claude cost-reduction search, not a one-time setup step. It is done after each model or effort change, including each step of the model × effort walk, the stage that moves through combinations of model tier and effort setting. The reason is that changing a lever can silently turn a healthy cache into a cost regression that resembles model behavior.